**After a `402` or `403`: retry, give up, or pay yourself**

An identical retry won't succeed while the cause of a `402` or `403` lasts, with one exception for the first seconds of a new connection. Stopping there costs nothing, since a Claude API refusal that comes before Claude starts a reply is billed to nobody. The third choice is to absorb the cost, unless Anthropic has limited your organization to billing customers. Authenticate as your operator service account instead of using the customer's access token. In linked billing (Claude Platform OAuth beta), the setting for this is `bill_to: "self"` inside `billing_policy`.